Staying well under $2,000 USD a day is something the daily limit alone does not do for risk detection in self-hosted Claude Managed Agents, since that limit, measured at list prices, only stops checks once spend reaches it. To reduce spend below that ceiling, an administrator narrows what the Claude Haiku 5.5 reviews cover by selecting fewer agents to review.